Preventing Claude from calling several tools in one response takes a single flag within `tool_choice`, but a search through a multi-language codebase needs three spellings to find it. Python code uses underscores: `disable_parallel_tool_use`. Java and PHP code starts with a lowercase letter and drops the underscores: `disableParallelToolUse`. C# and Go code capitalizes the first letter as well: `DisableParallelToolUse`. All three names refer to the same Claude API setting.